# Worked Example: An Authentication Timeout with a Valid JWT

**The situation.** A developer writes a meeting bot in C++ with the Zoom Meeting SDK for Windows. The program builds and runs, and the JWT (the token it authenticates with) is valid. The result is still an "authentication timeout".

**Where the guidance comes from.** The diagnosis below is that of the zoom-meeting-sdk-windows skill, which ships in the partner-built Zoom plugin in Anthropic's knowledge-work-plugins GitHub repository. By the skill's own account, its documents came out of real debugging of a Zoom SDK sample that did not function. They fall into Concepts, Examples, Troubleshooting and References, which cover why and how, complete working code, problem solving and lookup information respectively. A failure like this one belongs under Troubleshooting.

**The diagnosis.** The symptom points toward the token, but the skill ties it to a missing Windows message loop. The SDK uses the Windows message pump to deliver callbacks, the calls through which it reports events to the application. With no loop running, those callbacks are queued and never fire. The skill notes that this manifests as an "authentication timeout" even with a valid JWT.

**The remedy.** The developer adds a message loop, which the skill treats as mandatory and not optional. Its Windows Message Loop guide explains why the SDK requires a `PeekMessage()` loop, how to implement it correctly and how to diagnose callback issues.

**A related symptom.** Had the developer reported "Callbacks never fire" in place of "Authentication times out", the skill would have given the same direction, since it routes both complaints to the Windows Message Loop guide.